*I expected the 400 on my Claude Mythos 5.1 thinking block to work like a stack trace. Which API signal names the function that rewrote my history?*

None does. The Claude API's preserved-thinking check sees the request, and its three signals (`input_transformations`, the `anthropic-thinking-prefix-mismatch` header and the 400 text) never identify a line of your code. Narrow it down in three steps:

1. The header's `pattern` and `changed_validated` fields tell you where in the request to look.
2. A diff of consecutive requests, using `prefix_diff.py`, shows what changed at that spot.
3. A scan of your code shows what wrote the edit.

The header is unpublished and may change or stop without notice, so treat its fields as hints and detect breaks from the diff.